**Following the fixes without leaving Slack**

Lucía, a QA analyst, asked Claude to look after a pull request and now digs through the commit list on GitHub to work out what changed since lunch. She would rather read it where she already works.

When Claude Tag watches a GitHub pull request and fixes CI failures and review comments, she can ask for a post in the Slack thread after each push. One sentence in the task does it:

```text
Post here after each push saying what changed and why.
```

She can then follow the pull request from the thread instead of opening GitHub. The repository must be granted to the channel by an admin. If Lucía's team doesn't want Claude to merge once the fixes are in, it needs branch protection rules restricting who can merge, because task wording alone is not a control.